**Q: Claude Docs: is there a cheat sheet of hotkeys inside the editor?**

Yes, Claude Docs has its own keyboard shortcuts list built in. Put focus anywhere inside a doc, then press Cmd+/ on a Mac or Ctrl+/ on Windows, and the list opens. The ? key is also given as a way to open it, on both Mac and Windows. The condition to remember is focus: it has to be somewhere within the doc when you press Cmd+/ or Ctrl+/, so move into the doc first if you're working elsewhere in the Claude window.